`reply_mode` sets how Claude takes part in a Slack channel through the Claude Tag API, a beta for Claude Enterprise organizations. Its value is an object:

```json
{"type": "mention_only"}
```

With type `automatic` (**Respond automatically** in claude.ai), Claude reads the channel and replies when it can help, but it can stop reading a quiet or busy channel on its own. Type `always_awake` (**Always awake**) acts the same way, except that Claude doesn't stop reading on its own. That mode might not be available in a channel.